**Can I send `status: "pending"` or `"done"` in a tool result?**

Our job queue reports states such as pending, done and error. I'd like to pass them straight into `tool_result` blocks on the Claude Messages API.

**Answer:** Map them first, because `status` has three values:

| `status` | Meaning |
| --- | --- |
| `running` | The call is still running and accepts more results. |
| `completed` | The call has ended. |
| `failed` | The call has ended with an error. |

Only `running`, sent as a call's first result, makes the call async, so that you can send its outcome later. That needs the wait tool (`wait_20261101`) in `tools` and Claude Opus 4.8 or a newer model. In batch processing, a `tool_result` block can't have a `status` field at all.